**Best results: human alone or AI alone? What does the AI Fluency course say?**

Neither one alone. A key takeaway of Claude Academy's "AI Fluency: Framework and Foundations" course is that the most powerful outcomes emerge when humans and AI build on each other's strengths.

The human contribution stays central in this picture. Under Delegation, the competency of deciding what work to do with AI versus independently, the course says that a person's expertise and judgment remain the foundation of effective AI collaboration. It also notes that AI systems are only as useful and safe as people enable them to be through thoughtful engagement.